OnChainDiligence draws an explicit line between two kinds of information about autonomous-agent payments. One kind is provider claims, meaning what an external provider says happened. The other is independently observed evidence. According to its Claude marketplace listing, which describes it as independent evidence and reconciliation infrastructure, these two remain explicitly separated.